**Q: If I put a `__SYSTEM_PROMPT_DYNAMIC_BOUNDARY__` line in my `--system-prompt` text, how is it cached on Foundry?**

Since Claude Code 2.1.334, the text above that line gets its own cache breakpoint. The change applies when you pass `--system-prompt` with a `__SYSTEM_PROMPT_DYNAMIC_BOUNDARY__` line on Bedrock, Agent Platform, Foundry or gateways, or when experimental betas are off. Laid out, the prompt looks like this:

```text
(text that gets its own cache breakpoint)
__SYSTEM_PROMPT_DYNAMIC_BOUNDARY__
(rest of the prompt)
```

Foundry is one of the listed environments, so the upper part of your prompt gets that separate breakpoint there.